# Code review: a cleanup script for environment details

A teammate submitted this call to the Claude API's beta Update Environment method. The stated goal was to rename an environment, remove the metadata key `owner`, and leave the description alone.

```bash
curl https://api.anthropic.com/v1/environments/$ENVIRONMENT_ID \
    -H 'Content-Type: application/json' \
    -H 'anthropic-version: 2026-10-21' \
    -H 'anthropic-beta: managed-agents-2026-04-01' \
    -H "Authorization: Bearer $ANTHROPIC_API_KEY" \
    -d '{
          "name": "python-data-analysis",
          "description": null,
          "metadata": {"owner": ""}
        }'
```

**`description`: change requested.** A null here does not mean "no change". It clears the description to null. The way to preserve the existing text is to omit the field. An empty string is no substitute either, since the API stores it as an empty string. If a later revision writes new text, keep its length to 1024 or less.

**`metadata`: correct.** This parameter holds user-provided key-value pairs, and a key whose value is set to an empty string or to null is deleted. Note the contrast with `description`, where `""` and null produce two different stored values. For a metadata key, both lead to deletion.

**`name`: correct.** The new name falls inside the allowed length of 1 to 256.

**Missing fields: fine.** All five body parameters (`config`, `description`, `metadata`, `name` and `scope`) are optional, so the script need not send `config` or `scope`, and even a one-field body would be valid.

The corrected body:

```json
{
  "name": "python-data-analysis",
  "metadata": {"owner": ""}
}
```